**If I risk-accept a gap in the regulatory-legal plugin, it stays on record even though it stops showing as open, right?**

Correct. Risk-accepting is Mode 4 of the gap-surfacer skill in Anthropic's regulatory-legal plugin. The gap's status becomes risk-accepted, and the entry stays in the tracker rather than being deleted, but it drops out of the open-gaps report. The command takes `--accept` and the gap ID, plus a Rationale and the name of someone with authority under "Accepted by":

```
/regulatory-legal:gaps --accept GAP-002
Rationale: "Requirement applies only to [condition we don't meet]. Revisit if [trigger]."
Accepted by: [name with authority]
```

Replace `GAP-002` with the ID of the gap you are accepting.